An identity provider-issued assertion is one of the two kinds of identity assertion in Enterprise Managed Auth, the Claude connector feature for Team and Enterprise plans. The customer's identity provider issues and signs this JWT under its own issuer URL. It is made for a user who signed in to Claude through the organization's single sign-on (SSO). The other kind is Claude-issued.